A clinical data architect has physician notes in one system, lab values in another, and scans and procedure reports somewhere else. A cardiology chief asks her how any tool could decide who is eligible for a treatment when the facts are so scattered.

Qualified Health's platform, built with Claude Sonnet 4.5, handles this in two steps, as Anthropic's case study describes. First, it integrates fragmented clinical data, such as notes, laboratory results, imaging and procedural records. Second, it applies precise, guideline-based clinical criteria to determine patient eligibility across a broad set of cardiology practices. The case study explains why the first step is needed: health systems spent years digitizing records, but digitization left them with vast amounts of unstructured notes, imaging reports and test results spread over disconnected systems. Patients who meet the criteria then go to clinicians for review.